Noor is a tenant administrator overseeing several organizations in Claude for Government. One bureau reported behavior that the others didn't see, and she suspected its configuration had drifted from the tenant's. Comparing settings pages side by side looked like an afternoon's work.

She can put the question to Ask Claude, the panel in the Claude for Government admin portal. For tenant administrators, Claude is given more than other administrators get: the names of their organizations, the tenant's saved settings, and other organizations' settings where they differ from the tenant's. This holds in either view, so Noor can ask from the organization admin view or the tenant view.

A question such as "Which of my organizations have settings that differ from the tenant's?" draws on this context. For lists or free text typed into a setting, Claude sees only how much is saved.